Handed the admin role at a kayak-tour operator, a developer needs to tidy up where the Claude-based trip planner sends its traces: edit one target, pause another and remove a third. She assumes this calls for a script.

The Claude Console handles all three. Each target is an OpenTelemetry destination, which stores an OTLP endpoint and how to authenticate with it. Go to https://platform.claude.com/settings/opentelemetry, make sure the **Workspace** filter shows **All**, and click the destination to open its page. From there:

* To edit, change the settings and click **Save**.
* To pause or resume, click **Disable** or **Enable**.
* To remove, choose **Delete** in the **More actions** menu.

Deliveries stop within about a minute of disabling or deleting. In a Claude Console organization, changing destinations takes the admin role, while the developer role can view them.